Quantization, applied to embeddings (vectors that represent the meaning of text), means converting high-precision values such as 32-bit single-precision floats to a lower-precision format. Going to 8-bit integers reduces storage, memory, and costs by 4x. Going to 1-bit binary values reduces them by 32x. Voyage AI exposes this through the `output_dtype` parameter, which specifies the data type of the returned embeddings. Only supported Voyage AI models offer it, and the "Create text embeddings" reference of the Atlas Embedding and Reranking API lists which models accept each data type.